Two co-authors of a Model Context Protocol proposal keep reading their own draft differently. It describes a multi-step exchange, and they cannot agree on what a server has to do in the odd cases.

Drafting a conformance scenario now would help them. A scenario is a set of executable checks, written in TypeScript for the MCP conformance repository. SEP-2484 (created 2026-03-27, Final) encourages authors of a SEP, a protocol proposal, to draft one before Core Maintainer review, especially when the behavioral requirements are complex. Writing the test forces precision in MUST and MUST NOT language and exposes edge cases that the prose glosses over.

The early draft is optional. A small SEP may not justify the upfront effort, and the test is wasted if the SEP is rejected. The hard requirement applies only when an in-scope Standards Track SEP moves to `Final`.